**Bad, misdirected and oversized requests to Claude Managed Agents**

Sending a body bigger than the maximum allowed size to a Managed Agents endpoint (beta) produces status 413, labeled `request_too_large`. Asking for a resource that does not exist gives a 404 with `not_found_error`. Leaving out a required parameter, or sending a malformed request, results in a 400 whose type is `invalid_request_error`. In each case the label is read from `error.type` inside the JSON response body.